**Q: Our company has both a Claude Platform org and a Claude Enterprise org. Same steps for hooking up the customer-managed key in each?**

No, the two products handle it differently. Customer-managed encryption keys (CMEK) let Claude data be protected by a key you own in AWS KMS, and the work left after the key exists depends on the product.

Claude Platform takes three actions in the Claude Console: add the key, verify it, then attach it to a workspace. Claude Enterprise has no per-workspace step. You add a single key in claude.ai and it covers the entire organization.

Both commitments are permanent. A key attached to a Platform workspace, or added to an Enterprise organization, can't be removed or replaced, and Anthropic can't recover the protected data if the key is deleted.